Claude Code in Action is a free course on Claude Academy (academy.claude.com). It gives video walkthroughs of the patterns behind the prompts in the Claude Code prompt library, the page of copy-paste prompts for Claude Code that are tagged by task and role. The course is at https://academy.claude.com/courses/claude-code-in-action.